A new head of product inherits a half-finished feature and wants to know who first asked for it, when, and who agreed to pursue it. At a company following Anthropic's AI-native SDLC playbook, those answers sit in version control. For the Plan stage, the governance evidence is the committed `intent.md`, the proto-spec recording the original idea. It carries the author, the timestamp and the full revision history, logged in the git history of the intent home, which is the shared, version-controlled place where these files are kept. Approval belongs to the product owner. The accept or reject decision that sends the intent into Stage 2: Design is recorded as the merge or the closing review, so the new head can read both the request and the decision from git.